Three independent dimensions govern how tone adjusts in Tribe AI's Brand Voice plugin for Claude Cowork: formality, energy and technical depth. A content type such as cold outreach or an enterprise proposal gets a level on each of them. The plugin's brand-voice-enforcement skill brings these settings together, one row per content type, in a table called the Tone-by-Context Matrix.